**Debugging from call events when the calling code is out of view**

A developer tracing why several tools were invoked will find the individual calls in the session's events, each with the events it normally has, but not the code that issued them. That code is a script written by the agent and run by Anthropic's servers, and no event type exposes it. A client therefore works from the calls that actually run. This is how tool calling behaves in Claude Managed Agents sessions created with async tools.